A junior bookkeeper in his first week asks Claude Code for a filtered transactions link and then worries that he has no idea what his company's name looks like at the front of the dashboard address.

He does not need to know it. The tres-ledger-link skill, part of the TRES Finance plugin for Claude Code, tells Claude not to ask the user for the organization subdomain, the part that fills `<org-subdomain>` in `https://<org-subdomain>.tres.finance/ledger`. Claude resolves it from the MCP `get_viewer` query and uses the returned `orgName`:

```graphql
query { viewer { orgName } }
```

The skill also has Claude state the subdomain it used in its final message. If the value is wrong, the bookkeeper or his manager can see that and correct it in one shot before the link goes to anyone else.